**Who decides that a Managed Agents job becomes a run?**

The agent decides. In Claude Managed Agents (beta), an agent with dynamic workflows turned on works out for itself if and when a job should become a workflow run, meaning a server-side program that directs many agents. A permission policy won't gate that moment, since policies apply only to tool calls made by the run's agents. There is also no extra request to send. Your influence comes from written guidance, placed in the agent's system prompt or in the `user.message` that describes the work. Dynamic workflows rely on `multiagent_20261001`, a type not offered on Amazon Bedrock.